MCP servers and web tools each block agent saves on a self-hosted Claude Managed Agents server until their server setting is in place. Without MCP setup, you can't save an agent that names an MCP server. Without web tools setup, you can't save an agent that names a web tool and leaves that tool on. The default toolset is the exception to this visible failure: such an agent runs without web tools, and you get no error.